**Two actor types in the Compliance API Activity Feed involve API keys. When do I see each one?**

The split follows what the key was used for. `api_actor` marks a request to the Claude API or the Compliance API made with a customer-issued API key, and its fields are `api_key_id`, `ip_address` and `user_agent`. `admin_api_key_actor` appears when an organization admin manages users, invites, workspaces or API keys with an Admin API key, and it carries `admin_api_key_id`, `ip_address` and `user_agent`. One detail surprises people: a call to the Compliance API yields `api_actor` whether it was made with a Compliance Access Key or with an Admin API key.